Before submitting an addition to a lesson-planning skill, a freelance curriculum developer wonders whether he is promising that it works for every classroom, or vouching for it in any legal sense.

For Anthropic's k12-teacher-skills project, Section 6 of the Individual Contributor License Agreement v2.2 addresses this. Contributions, the original work a contributor submits to Anthropic, PBC, are provided on an "AS IS" basis, without warranties or conditions of any kind, whether express or implied. The text lists title, non-infringement, merchantability and fitness for a particular purpose, and states the list is "without limitation."

Two exceptions apply: the disclaimer holds unless applicable law requires otherwise or something different has been agreed to in writing. Absent either, the developer gives no warranty that his addition suits a particular classroom purpose.